Adspirer Retail Ads is a plugin listed in the Claude plugin marketplace on claude.com. It lets a user run retail media on two platforms, Amazon Ads and Walmart Connect, from within Claude. The plugin works through the Retail Ads MCP server, a Model Context Protocol server that Adspirer hosts. Its listing covers reporting, research and campaign management for those two advertising platforms.